At a game studio, Olga runs Claude Code sessions on the studio's own machines with the self-hosted runner. Her checkout hook, the script that runs at checkout during session setup, pulls down huge art assets and takes about 45 minutes. After an upgrade, sessions began failing during setup at the half-hour mark.

Claude Code 2.1.307 (October 21, 2026) changed the self-hosted runner so that checkout hooks are stopped after 30 minutes by default, and a stopped hook fails the session's setup. The limit is controlled by the runner's `--checkout-hook-timeout-min` flag. A hook that needs longer has two options: raise the value, or set it to `0`. Olga can pick a number of minutes comfortably above her 45, such as 60, or use `0`.